**Q: How does StackBlitz keep an agent going for an hour or more and still steer it partway through?**

It relies on hooks in the Claude Agent SDK, which Anthropic's case study credits with making Bolt's long design system runs feasible. The research phase of Bolt's design system agent can last from 40 minutes to an hour and a half, far longer than a typical five-minute prototype build. The stop hook is the one the case study singles out. With it, the StackBlitz team can keep an agent running across a long workflow, pass feedback back in, and change the agent's trajectory mid-run.